**The Dart and Flutter Plugin for Claude**

Dart and Flutter is the official Claude plugin for Dart and Flutter, and it appears in the Claude plugin marketplace. Its purpose is to support building natively compiled applications for mobile, web, desktop and embedded devices from a single codebase. The marketplace listing also describes those applications as "visually stunning."

Installing the plugin adds two kinds of component. The first is the Dart MCP Server, which runs on the user's own computer. The second is a collection of Flutter/Dart Skills, each one named for a particular development job and described by what it does. The skills include:

- dart-add-unit-test
- dart-build-cli-app
- dart-collect-coverage
- dart-fix-runtime-errors
- dart-generate-test-mocks
- dart-migrate-to-checks-package

Four of these six concern testing: writing unit tests, collecting coverage, generating mocks and migrating to a different package of test checks. A fifth, dart-fix-runtime-errors, deals with code that fails while running.

The remaining skill, dart-build-cli-app, addresses Dart command-line interface (CLI) applications. It covers five topics: architectural patterns, entrypoint structure, exit codes, stream routing and subprocess spawning. Its stated uses include building CLI tools and console utilities. A developer who writes a Flutter application for phones and desktops and also writes a Dart console utility therefore finds support for both kinds of work in the same plugin.